How long does an on-demand runner take to come online in a Claude Code self-hosted environment (public beta, Team and Enterprise plans)? On Claude Code v2.1.330 or later, the runner, which runs cloud sessions on your machines, publishes two timings to Prometheus. The seconds between Anthropic issuing the work order and accepting the registration appear as `claude_code_self_hosted_runner_order_to_registered_seconds`. The seconds between that work order and the first session assignment, absent on standby runners started by `--min-idle`, appear as `claude_code_self_hosted_runner_order_to_first_session_seconds`.